To let the Claude API accept v2.0 Microsoft Entra tokens from Azure managed identities, Anthropic needs the tenant's issuer URL, discovery mode (Entra publishes an OIDC discovery document), and an allowance for tokens lasting up to 24 hours. Four fields carry this:

```json
{"name": "azure-prod-tenant", "issuer_url": "https://login.microsoftonline.com/<TENANT_ID>/v2.0", "jwks": {"type": "discovery"}, "max_jwt_lifetime_seconds": 86400}
```

With the real tenant ID substituted into the URL, this JSON is the federation issuer used in Workload Identity Federation, the mechanism that exchanges an Entra token for an Anthropic access token.